Wrapping a list in a container such as `{ "forecasts": [ ... ] }` was the workaround Model Context Protocol (MCP) developers needed when a tool's natural result was an array. Returning the bare array at the top level was impossible, because the result field had to be an object with string keys, typed `{ [key: string]: unknown }`. The field with that old definition was `structuredContent`, and the limit held until SEP-2106, a proposal created on 2026-01-06, loosened it.